A finding that fair use is "debatable" or "likely" halts a DMCA takedown draft and sends the matter to an attorney for review. This happens at the fair-use gate, labeled *Lenz*, which is a distinct and earlier check than the loud gate that precedes final output. Only notices prepared with `--send` pass through the fair-use gate, while the loud gate must run before final output in `--send` and `--counter` alike. These rules govern `/ip-legal:takedown`, a skill in the ip-legal plugin of Anthropic's anthropics/claude-for-legal repository.